**Q: Building an approval screen for Claude Enterprise limit increase requests. Where does "current cap" and "spent so far" come from for each requester?**

Both come from the request itself. A pending request returned by the Spend Limits API endpoint `GET /v1/organizations/spend_limit_increase_requests` includes the requester's `actor.user_id` and a live `spend_summary`. That summary holds the member's current effective `amount` (the cap) and their `period_to_date_spend`, which is enough to decide without a separate lookup of the member's limit.

One value that your screen won't find is a requested amount, because requests don't carry one. The admin supplies the new cap when approving. Listing requests requires an Enterprise Admin API key with the `read:spend_limits` scope.